**Why Denver is in Fahrenheit and Tokyo is in Celsius in Claude**

A forecast for Denver comes back from Claude in Fahrenheit, while one for Tokyo comes back in Celsius. The unit follows the location: Fahrenheit applies to US places, Celsius applies to all others, and the choice is made automatically. Google Maps powers the underlying data. This is how the weather feature in the Claude apps works; its visual widget needs web search turned on and renders on web and desktop, with text used on iOS and Android.